**Q: I'm new to programming and want to actually learn while Claude Code helps me, not just copy its output. Any official plugins for that?**

Two official plugins are aimed at learning, and they work differently. explanatory-output-style gives educational insights about code choices. learning-output-style is for interactive learning and requests contributions at decision points, so you take part in the work. Both sit in the Learning & Guidance group of the plugins reference used by the claude-automation-recommender skill, from the claude-code-setup plugin in anthropics/claude-plugins-official. When that skill sees the signal "Learning/onboarding", its quick reference recommends explanatory-output-style. Either one installs by name, for example `/plugin install explanatory-output-style`.